A team that builds Linked billing into a product, so that a customer's Claude organization pays for the app's usage, should expect that endpoints, parameters and behavior may shift, and should not assume the feature is fit for production. The reason is its release status: Linked billing is part of Claude Platform OAuth, which Anthropic classifies as a Beta Service. Two sets of terms govern this prerelease software: the Service Specific Terms and the team's own agreement with Anthropic, such as the Commercial Terms of Service.